**I want a report of our Claude Enterprise connectors and of which ones members have asked for. Do I need a new admin key, or does the Compliance API have this?**

Neither, strictly. Connectors and members' connector requests are served by the Connectors API, a part of the Admin API rather than the Compliance API. However, a Compliance Access Key with the `read:compliance_org_data` scope is accepted on the Connectors API's read endpoints for as long as the Compliance API is on, so a read-only report can run on that key.

Check availability first. The Connectors API is in beta for Claude Enterprise organizations, organizations with HIPAA readiness enabled can't use it, and each request needs the header `anthropic-beta: ce-connectors-2026-09-16`. Its paths begin with `/v1/organizations`, for example `GET /v1/organizations/connectors`.